Months ago the install check passed on Elena's cluster, and Claude agent sessions have run there since. This weekend the network team swaps the cluster's network plugin, and she assumes that something in the cluster will complain if the sandboxes are affected.

For Claude Managed Agents self-hosted sandboxes installed with the `cma-sandboxes` Helm chart, that assumption does not hold. The checks belong to the command `cma-dispatcher preflight`, and nothing repeats them while the dispatcher pod runs. Elena has to run `preflight` again after any change to the cluster, its network plugin, the Agent Sandbox controller that manages the sandbox pods, or the chart's settings. From her own machine, on an `eks` or `generic` cluster:

```sh
ANTHROPIC_ENVIRONMENT_KEY="$KEY" ANTHROPIC_ENVIRONMENT_ID="$ENV_ID" ANTHROPIC_BASE_URL="$BASE_URL" \
  cma-dispatcher preflight -namespace cma -skip-network-probe
```

GKE needs `-claim-mode direct -api-version auto` added. Google upgrades the GKE add-on with the cluster, so there the check follows every cluster upgrade.